# How to fetch one tunnel certificate with the Claude Tunnels API

Get Tunnel Certificate is the Claude API endpoint that looks up a single certificate on a tunnel by its ID. It belongs to the Tunnels API, which is in research preview and may change without a deprecation period.

**1. Collect two IDs.** The request needs the tunnel's ID, a string of the form `tnl_...`, and the certificate's ID, a string of the form `tcrt_...`. Both go in the URL path, as `tunnel_id` and `certificate_id`.

**2. Build the path.** The method is GET, and the tunnel comes before the certificate:

```
GET /v1/tunnels/{tunnel_id}/certificates/{certificate_id}
```

**3. Add the preview header.** The Tunnels API requires `anthropic-beta: mcp-tunnels-2026-06-22`.

**4. Send the request.** With `TUNNEL_ID`, `CERTIFICATE_ID` and `ANTHROPIC_API_KEY` set in the shell, this curl command retrieves the certificate:

```bash
curl https://api.anthropic.com/v1/tunnels/$TUNNEL_ID/certificates/$CERTIFICATE_ID \
    -H 'anthropic-version: 2026-10-21' \
    -H 'anthropic-beta: mcp-tunnels-2026-06-22' \
    -H "Authorization: Bearer $ANTHROPIC_API_KEY"
```

**5. Read the result.** A 200 response carries seven fields. The example below uses placeholder values:

```json
{
  "id": "id",
  "archived_at": "2019-12-27T18:11:19.117Z",
  "created_at": "2019-12-27T18:11:19.117Z",
  "expires_at": "2019-12-27T18:11:19.117Z",
  "fingerprint": "fingerprint",
  "tunnel_id": "tunnel_id",
  "type": "tunnel_certificate"
}
```

Three of the fields, `archived_at`, `created_at` and `expires_at`, hold timestamps. The `type` field reads `"tunnel_certificate"`, and `id`, `fingerprint` and `tunnel_id` complete the body.